**Q: My mornings are twenty browser tabs and a lot of copy-pasting numbers from one place to another. Half the time I can't remember where a figure came from. Does Anthropic have anything for this?**

Claude for Financial Services targets that problem. It connects Claude to the data sources and tools that financial professionals use every day, so you no longer have to juggle multiple browser tabs to collect information. It also improves source verification, which speaks to your trouble tracing a figure back to its origin. Both changes reduce the risk of errors that come from gathering data by hand. The solution includes Claude Enterprise with specialized financial analysis capabilities, and it is intended for research and analysis rather than investment advice.